An IT architect at a retailer sends a quarterly survey asking teams which add-ons and automated helpers they have attached to Claude. Half the teams never answer, and the list is stale within a week.

Sun Security builds the list from actual activity. Using the Claude Compliance API, it discovers and inventories the agents, MCP servers, skills, and plugins in use across Claude, Claude Code, and Cowork. MCP is the open standard through which these servers connect to Claude. Sun Security enriches the activity with endpoint, SaaS, cloud, and identity context to surface sensitive-data exposure and risky agent behavior.

In her Claude Enterprise organization, the Primary Owner enables the Compliance API under Organization settings > API. An Owner can then create a key limited to their own organization, or the Primary Owner can create one covering every linked organization. The Sun Security setup guide follows.